# Two Terminal Value Methods Compared: Perpetuity Growth and Exit Multiple

A discounted cash flow (DCF) model in the initiating-coverage skill, part of the equity-research plugin in Anthropic's financial-services repository, includes a terminal value alongside the projected cash flows. The skill's `valuation-methodologies.md` reference offers two ways to compute it.

| | Perpetuity growth | Exit multiple |
|---|---|---|
| Starting figure | Final-year free cash flow (FCF) | Final-year EBITDA |
| Key assumption | Perpetual growth rate g, typically 2-3%, not exceeding GDP growth | A multiple based on current trading comps |
| Fit | A company that has reached stable, mature growth | More appropriate for cyclical businesses |

The formulas are as follows, with WACC meaning weighted average cost of capital:

```
Terminal Value = FCF(final year) × (1 + g) / (WACC - g)
Terminal Value = EBITDA(final year) × Exit Multiple
```

Whichever method is chosen, the reference says always to run sensitivity analysis on key variables. It lists a two-way table of WACC against the terminal growth rate, Base / Bull / Bear revenue growth scenarios, and margin assumptions tested as operating leverage scenarios. A fourth test, sensitivity to the terminal multiple, applies if the exit multiple method is used.

This is the reference's example of the two-way table:

```
           Terminal Growth Rate
WACC      2.0%    2.5%    3.0%
8.0%      $45     $48     $52
9.0%      $40     $43     $46
10.0%     $36     $39     $41
```

In that example, the value runs from $36 at a 10.0% WACC with 2.0% growth to $52 at an 8.0% WACC with 3.0% growth.